**Q: I'd like one search box that turns up Confluence pages, spaces and people all at once. Is there a single endpoint for that, and how do I tell the results apart?**

There is. `GET /rest/api/search`, a v1 endpoint in Confluence Cloud, searches content, spaces and users together. The confluence plugin's API reference in Anthropic's claude-tag-plugins repository lists its parameters as `cql` (the Confluence Query Language query), `limit`, `start`, `includeArchivedSpaces` and `excerpt`, where `excerpt` is `highlight`, `indexed` or `none`.

Results are typed, so each one appears under one of these keys:

```
.results[].content
.results[].space
.results[].user
```

When only people matter, `GET /rest/api/search/user` searches users. It takes `cql`, `limit` and `start`, with a query such as `user.fullname ~ "jane"`.